Somebody retyped the hostname from a chat message, and a developer at a car rental agency isn't sure that every character survived. She is about to deploy the stack that connects Claude to the fleet tools, and she hopes that the installer would complain about a typo.

It would not. In a Claude Enterprise MCP tunnel, the stack's setup component has no way to detect a wrong tunnel domain, so the check is manual and happens before the install. She asks an Owner of the claude.ai organization (Owner or Primary Owner) to open the tunnel's page under **Organization settings > Tunnels** and compare two values with her configuration: the tunnel ID, which starts with `tnl_`, and the domain, which looks like `abc123.tunnel.anthropic.com`. For a Helm install, those values are in `values.yaml`. For Docker Compose, they are in `.env`.